**Q: One of the memories in my Bedrock memory store is junk left over from testing. I want to get rid of only that one and keep the store. Which call does that in the Anthropic Go SDK?**

Use `client.Beta.Bedrock.MemoryStores.Memories.Delete`, a beta method in anthropic-sdk-go. It takes a context, the `memoryID` string of the memory to delete, and an `anthropic.BetaBedrockMemoryStoreMemoryDeleteParams` value.

```go
// params is an anthropic.BetaBedrockMemoryStoreMemoryDeleteParams
deleted, err := client.Beta.Bedrock.MemoryStores.Memories.Delete(ctx, memoryID, params)
if err != nil {
	return err
}
```

This sends `DELETE /v1/memory_stores/{memory_store_id}/memories/{memory_id}` and returns `(*anthropic.BetaManagedAgentsDeletedMemory, error)`. Check that `.Memories` is in the call chain, because `client.Beta.Bedrock.MemoryStores.Delete` is a different method that targets the store itself with `DELETE /v1/memory_stores/{memory_store_id}`.